**Respelling a reserved name doesn't get a marketplace into Claude Code**

A plugin marketplace called `claude.code.plugins` can't be added to Claude Code, even though that exact string isn't reserved. Claude Code treats it as a variant spelling of the reserved name `claude-code-plugins` and refuses it at add time. The way forward is to pick a new name that doesn't spell any reserved name and repeat the add. The refusal in this case is `Failed to add marketplace: "claude.code.plugins" is another spelling of "claude-code-plugins", a reserved marketplace name.`